**Briefing: Claude Enterprise security and admin features, November 5, 2026**

Anthropic announced four groups of security and admin features for Claude Enterprise on November 5, 2026: a security center, inference hooks, centralized management, and additional access controls. The features are available for Claude Enterprise, with some exceptions during beta that the Help Center lists.

**Generally available at the announcement.** Centralized management and inference hooks had both reached general availability. Inference hooks come in two kinds. A prompt hook sends a prompt from a supported Claude product to the organization's security tool for a check, and a pre-tool-call hook checks a tool call in a supported Claude product before that call runs.

**In beta at the announcement.** The security center was in beta, as were the access controls for signing members out through the Admin API and for the self-serve IP allowlist. An IP allowlist restricts access to most Claude products to the IP addresses that the organization approves, and Enterprise admins can now set one up and manage it without going through Anthropic. The access controls also let admins block personal and other outside Claude accounts in Claude Desktop on managed computers, and managing Claude Desktop settings in Organization settings was in beta too.

**A related beta.** Anthropic had also recently announced an Endpoint Detection and Response (EDR) integration, which runs an organization's own sensor inside the virtual machine that Cowork uses on the user's computer. On November 5, 2026, it was in beta on macOS and Windows for Claude Team and Enterprise, and for the Claude desktop app on Amazon Bedrock, Google Cloud Vertex AI, and Microsoft Foundry. It is deployed through MDM (device management) for supported vendors.